The Meeting SDK Electron runbook in the partner-built Zoom plugin (Anthropic's knowledge-work-plugins repository) includes a fast decision tree with a branch for the symptom "UI loads but cannot join." It attributes that symptom to a wrong role, ZAK or password field, or to invalid meeting data. In the runbook's credentials list, the ZAK is the item needed for host start flows when applicable.